An architecture firm's developer added upload scanning to the server that already vets staff prompts to Claude. The upload handler is still buggy, and she assumed its crashes could only hurt uploads. Then prompt vetting stopped as well.

Inference hooks, available to Claude Enterprise organizations, send what you choose to check to your AI security server for an allow or deny verdict. File checks (beta) do not get a separate safety switch. Failed file checks count toward the same circuit breaker as failed prompt and tool call checks. The breaker trips on sustained webhook failures attributable to your server, and a trip stops checks of every kind.

Her broken file handler therefore took prompt and tool call checks down with it, and the **Failure handling** setting now decides every inspected request. Fixing the handler and turning **Enforce verdicts** back on resets the breaker.